**Slots that change from one call to the next**

A reusable prompt for Claude has fixed wording plus slots whose content differs each time, and it should hold up across a wide range of content in those slots. The convention in Anthropic's synthetic test data notebook (Claude Cookbook, published August 16, 2024) is to mark each slot with a name inside double curly braces, as in `{{thing1}}` or `{{thing2}}`. The notebook's term for these double-braced placeholders is "variables."